Three tickets land on support engineer Femi's desk about a Linux product built on Zoom video. One customer cannot get into a session at all, another sees video that stays stuck, and a third reports odd behavior since the last update. Femi needs a likely cause for each.

The "Fast Decision Tree" in the Video SDK Linux preflight runbook pairs these symptoms with causes. The runbook is part of the Zoom plugin in Anthropic's knowledge-work-plugins repository.

- A join that fails immediately points to an invalid or expired token, or a session field mismatch.
- Stuck media state points to a listener binding/order issue, or a permission/device problem.
- Inconsistent behavior after an update points to a wrapper/native SDK version mismatch.

Femi checks the token and session fields such as `sessionName` and `userName` for the first ticket, listeners, permissions and devices for the second, and SDK versions for the third.